A developer running three agent servers for an online retailer's returns desk pushes one configuration change to all of them. Two come back up, and the third, still on an earlier release, fails to start. The change was meant to stop the per-reply records that the server keeps.

The setting involved is `store.model_request_retention_days` in self-hosted Claude Managed Agents, where you operate the servers yourself. A value of `0` stops the records of model replies and permanently deletes them from the database. An earlier release of the server fails to start with the setting, which explains the third machine.

The order that works is:

1. Upgrade every server to the latest release.
2. Set `store.model_request_retention_days`.
3. Restart the servers.

With `0`, deletion usually happens within 2 hours of the last restart.